A line looks redundant to the newest developer at a beekeeping supply store. The settings that let the shop's GitHub Actions jobs call the Claude API mention the organization twice, and she opens a change to delete the second mention.

The settings are a federation rule for Workload Identity Federation (WIF), which trades a workflow's GitHub identity token for a short-lived Anthropic access token when the token's claims match:

```json
"match": {
  "subject_prefix": "repo:your-org/your-repo:ref:refs/heads/main",
  "audience": "https://api.anthropic.com",
  "claims": { "repository_owner": "your-org" }
}
```

She should keep the line. `subject_prefix` tests the `sub` claim, a single string that encodes owner, repository and trigger context. `repository_owner` is a separate claim in the same token, and pinning it under `claims` states the owner explicitly. It serves as defense in depth, a second check against edge cases in how `sub` gets parsed.